A nightly invoice-sorting job trades its identity provider's JWT for a Claude API token. The developer configured a one-hour lifetime, but the token he receives lasts only 20 minutes.

Workload Identity Federation, the Claude Platform feature performing that exchange, applies two limits to the minted Anthropic access token and takes the lesser one. The first is `token_lifetime_seconds` on the federation rule, the resource that decides which JWTs are accepted; its default is 3,600 seconds. The second is twice the remaining lifetime of the presented JWT. The result never drops below 60 seconds.

His JWT had 600 seconds left, so the second limit was 1,200 seconds, less than 3,600. A JWT with 1,800 seconds or more remaining would have yielded the full hour. The JWT-based bound keeps an Anthropic token from outliving the upstream identity by more than a small margin.